**How the voice language behaves in Claude's voice mode**

The voice language is the language used in voice mode, Claude's spoken conversation feature. Until the user chooses one, voice mode may start in the device's language. Once a choice is made, changing the app's display language does not alter it. During a voice conversation the user can also ask Claude to switch languages. For talking in person with someone who speaks another language, live translation can be used on the phone.